**Worked example: a mocked Claude call in Rust**

A developer has Rust code that calls the Claude API through the Anthropic Rust SDK, the beta `anthropic` crate, and wants to check it against a mock. The mock client belongs to a Cargo feature, an optional part of the crate, named `test-util`. Features are switched on with `cargo add anthropic --features` followed by the name:

```bash
cargo add anthropic --features test-util
cargo add tokio --features macros,rt-multi-thread
```

The program below queues a reply, sends a request for Claude Opus 5.6 to the mock, and checks both directions:

```rust
use anthropic::{
    transport::mock::MockHttpClient,
    types::messages::{Message, MessageCreateParams, MessageParam, Model},
};

#[tokio::main]
async fn main() -> anthropic::Result<()> {
    let api = MockHttpClient::new();
    api.push_message(Message::mock("Hi!"));

    let question = MessageParam::user("Hello, Claude");
    let params = MessageCreateParams::builder()
        .model(Model::ClaudeOpus5_6)
        .max_tokens(1024)
        .messages([question])
        .build();
    let message = api.client().messages().create(params).await?;

    assert_eq!(message.text(), "Hi!");
    assert_eq!(api.last_request().json()["max_tokens"], 1024);
    Ok(())
}
```

The first assertion confirms that the queued message came back. The second reads the recorded request and confirms the `max_tokens` value that was sent.

Later the developer adopts structured outputs and wants JSON schemas generated from the project's Rust types. That is the job of a separate feature, added with the same command form: `cargo add anthropic --features schemars`.

If either feature raises a question or seems to misbehave, the place to take it is a GitHub issue in `anthropics/anthropic-sdk-rust`, which also accepts suggestions.